**What does a bad versus good results claim look like in outreach-composer?**

The gotchas file for the outreach-composer skill in Anthropic's small-business plugin shows the invented-result mistake with two pieces of sample text. The bad one reads:

```
We've helped dozens of property managers reduce HVAC spend by up to 30%.
```

The file asks where 30% came from and answers, "Nowhere." The good one reads:

```
Corwin & Bay went from 9 separate contracts to 1 last year, came out 14%
cheaper.
```

The second version names a single sample customer, Corwin & Bay, and states a concrete before and after: nine contracts became one, at 14% lower cost. In a real email, the skill says such a figure must come from actual customer data or be left out.